At a materials research lab, the grants administrator needs to report what the scientists' use of Claude's science tooling cost last month. The figure she pulled looks small given how often the postdocs say they use it.

She used the right report: the Claude API's Get Cost By Dimension endpoint, `GET /v1/organizations/analytics/cost`, with product in `group_by[]`. It is in beta, requires `anthropic-beta: analytics-usage-cost-2026-08-24`, and takes an Admin API key or a key with the `read:analytics` scope. The `group.product` value `science` stands for Claude Science.

The row may not capture everything, though. When people use the Claude Science plugin in chat and Cowork, that usage can be reported under `chat`, `cowork`, or `chat_cowork_unified` (Cowork's features inside claude.ai chat) instead. If the postdocs work through the plugin, part of their spend can sit in those three rows.